**Getting only the final answer from a tool conversation**

Often a Go program cares about Claude's finished reply and has no need to step through each message exchanged while tools run. For that one-shot usage, the Anthropic Go SDK's tool runner (beta), created with `client.Beta.Messages.NewToolRunner`, offers `RunToCompletion`. What comes back is an error to check and a `*BetaMessage`, whose content is a slice of blocks, `[]BetaContentBlockUnion`, rather than a single string.

```go
message, err := runner.RunToCompletion(context.Background()) // message is *BetaMessage
```